Daniel runs a four-person data team that uses three Claude Code plugins. Creating and hosting a separate catalog file for such a short list feels like too much upkeep, and he would prefer to keep the list in configuration.

Claude Code offers the `settings` marketplace source type for that. Most marketplace sources point to a `marketplace.json` stored somewhere, while this one carries the catalog inline in its `plugins` field, with no hosted file. Daniel writes it by hand in the `extraKnownMarketplaces` setting, a map from marketplace name to an object with `source`, because `claude plugin marketplace add` doesn't produce this type.

Two rules govern the `name` field. It must equal the `extraKnownMarketplaces` key, so an entry under `data-team` needs `"name": "data-team"`. It also can't be a reserved name, such as `claude-plugins-official`.